A long conversation or task in Claude Desktop on Claude for Government needs room to continue. To free that room, Claude writes a summary of the earlier portion and proceeds from it. A model whose context window holds about 200,000 tokens (200K) reaches this point sooner than one whose window holds about one million (1M), a token being roughly a word or part of one. The app's name for the process is compacting.